Priya, a corporate development analyst, has a valuation workbook in which the discount rate feeds dozens of cells across several tabs. Her director wants to see the result at 8%. Last time she retyped numbers by hand, she pasted a value over a formula and a total stopped moving.

Claude for Excel, the add-in that brings Claude into Excel for Pro, Max, Team, and Enterprise plans, suits this job. It updates cell values while keeping formula relationships intact, so the cells downstream of a change recompute correctly. With the workbook open, Priya types into the add-in:

"Change the discount rate to 8% and update dependent calculations."

When the director then asks how sensitive the valuation is to growth, she follows with:

"Flex the growth rate from 5% to 10% and show me the impact on terminal value."

She reviews the changes before finalizing the workbook.